**What ends up in the Activity Feed for Inference hooks file checks? Will I see details about the file?**

File checks (beta) in Inference hooks for Claude Enterprise add Activity Feed records in two cases: a file was denied, or a file proceeded because no verdict could be obtained from your AI security server. The record states that a file was involved and contains no further file data.

Three situations leave no record at all:

* The file was refused because of its size.
* The file was refused with no verdict.
* The file proceeded because Anthropic couldn't read whether your organization may use Inference hooks.

The feed therefore doesn't list every refused file.